Confirming in the Claude Console that a customer's profile has an active connection means looking for the **Linked** status on the User profiles page. Not every member can do this. For Claude Platform OAuth linked billing, which is in beta, that status and the other two, **Unlinked** and **Not linked**, are hidden from some members, and so is the **Unlink** action. They're visible only to members who have the Admin role.